**I keep hearing about Docker Sandboxes. Is that a Claude Code feature I switch on, like `/sandbox`?**

It isn't part of Claude Code. Docker Sandboxes is a standalone product made by Docker. It can run Claude Code in a microVM that has its own Docker daemon, which puts it among the virtual machine approaches to isolating Claude Code. Docker documents it at https://docs.docker.com/ai/sandboxes/.

The `/sandbox` command is a different thing. It opens the panel for the sandboxed Bash tool built into Claude Code, which uses operating system primitives on the host to restrict Bash, PowerShell, and Monitor tool commands and does not require Docker.